Wen's document-triage agent runs Opus 5.5 at its default medium effort on the Claude API. He wants it faster and cheaper but can give up very little accuracy, so he is weighing a mid-size model turned up against the smallest one turned down.

The Claude Cookbook's latency eval (November 2, 2026) tested both. The Opus 5.5 medium baseline scored 98.4%, with a 6.2s p50 (median), an 11.8s p90 (90th percentile) and $0.0377 per task. Sonnet 5.5 at high effort scored 97.5%, with a 4.0s p50, an 8.7s p90 and $0.0201 per task. Haiku 5.5 at low effort dropped to 90.4% correct.

Sonnet 5.5 with `output_config: {"effort": "high"}` is the first candidate for Wen to try. Those results came from a different agent, and a smaller model may pass an eval yet fail a harder request later, so he should confirm on his own documents.